File names deserve the same attention as prompts in a HIPAA-ready Claude API integration. Along with Claude's responses, attached images and PDFs, and metadata associated with message content, they are where individually identifiable health information typically appears. Billing data, support tickets, workspace names, and user details (name, email, phone number) are treated differently, because Anthropic's Business Associate Agreement (BAA) doesn't expect such information in them. The term for this category of data is protected health information (PHI).